**`availableModelsMatch` in Claude Code**

`availableModelsMatch` is a managed setting that changes how entries in the `availableModels` allowlist are matched. Set to `"exact"`, it makes each model ID permit only the version it names, rather than also permitting later releases that extend the ID. An `"exact"` list affects the Default option only when the managed `availableModels` list names at least one model or family. The key requires Claude Code v2.1.283 or later.

```json
{
  "availableModels": ["claude-opus-5"],
  "availableModelsMatch": "exact"
}
```